A developer who parses Claude Messages API events by hand has to know where a refusal by a safety classifier becomes visible. A refused stream can first close its content block with `content_block_stop`, and it ends with `message_stop`. Neither of those two events states why the response ended. The event between them does: `message_delta` contains `stop_reason` `"refusal"` and the `stop_details` object that describes the refusal.